Rebuilding a Claude Code conversation message by message from OpenTelemetry events means matching them against the session transcript, whose format is internal and changes across versions. Treat the matching as version-specific, since any release can break it. Tool activity, meaning `tool_result`, `tool_decision`, `assistant_response` events for messages sent with a tool, and `safety_event` events other than end-of-turn ones, matches on `tool_use_id`. API events match the `requestId` field of assistant entries through `request_id`. The `user_prompt`, `assistant_response` and `api_response_body` events match on `message.uuid`.